**I'm new to Claude Code and my team is on GitLab. Does it recognize merge requests, and can I set it up with `/install-github-app`?**

Merge requests are recognized. Claude Code 2.1.259 added recognition of the `glab mr` commands `create`, `merge`, `close`, `reopen`, `note` and `update`. With that, a GitLab merge request appears as `MR !N` in the collapsed tool summary, and the MR badge in the footer refreshes.

The `/install-github-app` command will not set up GitLab, because it is GitHub-only. Since 2.1.259, running it inside a GitLab repository makes it say so and point you to the GitLab CI/CD docs.